To put together a universe of potential strategic and financial acquirers, Claude is told to load a skill first and to do the work with it. In the Investment Banking plugin from Anthropic's GitHub repository anthropics/financial-services, the skill for this purpose is `buyer-list`, one of the plugin's Deal Materials skills. The instruction to load it comes from the plugin's `/buyer-list` command.